A cap of 120 calls a minute applies to the credentials behind Claude's access to a freelancer's or small team's books. If that access needs to end, revocation is instant and is done from Settings > Developer. Both the rate limit and the revocation path belong to the SuperBooks connector, as its listing in the Claude marketplace states.